Yusuf, a site reliability engineer, has a Claude Code conversation open in one terminal window that he also follows from his phone. He resumes the same conversation in a second terminal and sees this notice:

```text
Remote Control not started here
```

Remote Control is the Claude Code feature that connects a session on his machine to claude.ai/code and the Claude app. The notice appears when a conversation is resumed in a second terminal while the first one still has Remote Control turned on. Since Yusuf wants to work from the new window, he types `/remote-control` in the second terminal, which moves Remote Control over to it.